**Syntax for invoking a Claude plugin in Cowork vs. Claude Code?**

In Cowork, run one of the plugin's commands (its named actions) by typing:

```
/plugin-name:command
```

You can also describe the task in Cowork and let Claude load the skill that matches it. Cowork runs the plugin's agents as well, the specialists Claude can delegate part of a task to.

In Claude Code, run a plugin's skill by typing:

```
/plugin-name:skill-name
```

Substitute the real plugin, command, and skill names, which are listed on the plugin's page at claude.ai/customize/plugins/yours. In either app, connect any connector the skill or command uses beforehand.